**Zero data retention and unified Claude**

*I'm an Owner and our organization uses zero data retention. Which toggle turns on chat and Cowork in one conversation for us?*

There isn't a way to do that. Organizations that use zero data retention (ZDR) can't have the unified Claude experience enabled. That experience, which places chat and Claude Cowork in a single conversation, is otherwise available to Team and Enterprise plans where **Chat and Cowork unified** is turned on, but ZDR rules it out. The February 1, 2027 default-on date for organizations with customer-managed encryption keys (CMEK) doesn't change this, because that date doesn't apply to organizations that also use ZDR.